**Q: The Zoom plugin's Team Chat skill in anthropics/knowledge-work-plugins has a runbook file. I assume an agent skill has to include one of those to be valid?**

No. The Team Chat 5-Minute Preflight Runbook in the partner-built Zoom plugin addresses this itself. It describes the runbook as an operational convention that is recommended, and it says plainly that it is not a required skill file. The standard entrypoint for an agent skill is `SKILL.md`. According to the runbook, `SKILL.md` also serves as a navigation convention for larger skill docs. So the two files have different standing: `SKILL.md` is the standard way into a skill, while `RUNBOOK.md` is an optional companion, here a quick checklist for common Zoom Team Chat failures.